**Zero data retention and Google Cloud workspaces in Terraform**

For zero data retention, a Workspace's `safeguards_storage` accepts the value `none`. For managing workspaces and telemetry destinations on Google Cloud, four resource types and their data sources work with `platform = "google_cloud"`: `anthropic_workspace`, `anthropic_beta_workspace`, `anthropic_telemetry_destination` and `anthropic_beta_telemetry_destination`. Both capabilities arrived together on 2026-12-18, in version 0.4.0 of the Anthropic Terraform provider, which is in public beta.